Take one session that runs on your own Managed Agents server with the inference provider left at its default. Every time the agent needs the model, the outgoing request holds the conversation up to that moment, and it also identifies the session, the session's agent, and the session's environment by their IDs. In self-hosted Claude Managed Agents, the default provider that receives all of this is the Claude API.